TTLT, short for time to last token, counts how long a task in a Claude application takes until it is fully finished. Every model call and every tool run inside the task adds to it. It is one of two latency metrics that the `/claude-api latency-optimize` workflow offers when asking which wait matters most. The other is time to first output (TTFT), which ends much earlier, when the first text or tool call appears.